Her podcast tool does three jobs with Claude: it writes show notes, picks chapter titles and drafts social posts. Listeners have grumbled about the chapter titles, and the developer's only check so far has been skimming a few episodes by eye.

The claude-api skill has a command for this, `/claude-api build-eval`, which builds an eval for a Claude-powered application. An eval is a set of inputs, a way to run the app on each one, and a way to grade each output. Text placed after the command is its argument and states what she wants to measure:

```
/claude-api build-eval chapter titles for podcast episodes
```

The workflow takes that argument as the answer to its opening question about which feature to evaluate and confirms it with her. Each eval covers one flow, so show notes and social posts would need evals of their own.